**`memory` and `mcpServers` in a Claude Agent SDK `AgentDefinition`**

Two optional fields of a subagent definition connect it to outside sources. `memory` picks the agent's memory source and accepts exactly three values: `'user'`, `'project'` or `'local'`. `mcpServers` is an array whose entries are either server names (strings) or inline configuration objects. The servers listed there are added on top of any MCP servers the agent inherits. The server name below is a placeholder.

```typescript
"research-assistant": {
  description: "Explores files and summarizes findings.",
  prompt: "You are a research assistant.",
  memory: "project",
  mcpServers: ["my-server"]
}
```